`skill_name_taken` is the `error_code` on a `409` that the Claude Enterprise Plugins API can return when you create a plugin version. Two conditions trigger it together: the plugin sits in the library marketplace, and the uploaded version adds a skill named the same as an organization skill. There are two ways out. Give the plugin's skill a different name, or remove the organization skill in claude.ai.